A security reviewer at an online retailer has just seen a new machine identity called `inventory-sync` appear in the company's Anthropic organization. He searches it for the rule that decides which workload may act under that name and finds none. He is looking in the wrong place. A Claude API service account, created through the beta endpoint `POST /v1/organizations/service_accounts`, is a pure identity: a name plus an organization. Authorization lives on whatever references the service account, which means the workload identity federation rules that target it.

His review should therefore cover the federation rules pointing at `inventory-sync`. The service account object does carry an org-level role in `organization_role`, either `developer` (the default) or `admin`, and a token with `org:admin` scope can do only what the service account's roles allow.